**Q: How long is the output of the intervention step in Anthropic's clinical trial protocol skill, and how does it avoid hitting token limits?**

Step 3 (Intervention Details) of the clinical-trial-protocol skill in the anthropics/healthcare GitHub repository generates approximately 1,200 lines of protocol content, written to `waypoints/03_protocol_intervention.md`. The figure is approximate. The step's quality checklist has Claude verify the length with the wording "~1,200 lines (appropriate for complexity)".

The step stays within token limits by narrowing its scope. It focuses only on Section 6 (Study Intervention) and Section 7 (discontinuation and withdrawal) and does not try to write the whole protocol at once. This fits the skill's modular design, which its README describes as a way to stay within output limits.